**I already keep my Anthropic key in my shell environment. Is the `.env` file mandatory for the Rust MCP client, or can I skip it?**

You can skip it. The client built in the Rust Model Context Protocol (MCP) tutorial (docs version 2026-07-28) loads `.env` only when that file exists, so its absence is fine provided the key arrives another way. Exporting the `ANTHROPIC_API_KEY` variable in the shell works as well:

```bash
export ANTHROPIC_API_KEY=your-api-key-goes-here
```

If you later decide you prefer a file, put the same variable in `.env` and add `.env` to your `.gitignore`. With either route, the key comes from the Claude Console and has to be kept secure.